**Review notes on a survey-analysis agent specification**

The specification covers an agent on the Claude Messages API that cleans survey exports and writes reports. Comments follow by paragraph.

**¶2, "one custom tool for everything."** Four existing tools cover this. The code execution tool runs Python and Bash in a sandboxed container. With the bash tool, Claude requests shell commands that run in a session keeping its state between commands. The Anthropic-defined text editor tool views, creates and edits text files. The memory tool stores and reads information across conversations in a directory of memory files.

**¶4, custom loop and logging.** The tool runner in the Anthropic SDKs executes our tools when Claude calls them and returns the results. Memory tool helpers leave us only the storage to write. The runner's compaction helper requests a summary of earlier messages after the current turn and its tool calls finish. Logging fits SDK middleware, a hook that runs before each request goes out and after its response comes back.

**¶5, "prompt Claude to always load the codebook first."** Forced tool use makes Claude call a tool, or one particular tool, instead of answering directly.

**¶6, waiting on the slow export.** Async tools let us answer the call immediately and deliver the result when ready, while Claude keeps working.

**¶8, validation.** Separate the two needs. Strict tool use holds tool inputs to the tool's JSON Schema, and structured outputs hold the final response to a schema we give. Typed structured output helpers can build that schema from our report type and parse the response into it.